**Does the poller run my tools too? I assumed it was a lighter worker.**

It doesn't run tools. In the Anthropic TypeScript SDK, `client.beta.environments.work.poller(...)` is a `WorkPoller`, and polling is all it does for a self-hosted managed-agents environment. It claims work items, yields each one to your loop, and stops the item when your loop body returns.

```ts
for await (const work of client.beta.environments.work.poller({
  environmentId: process.env.ANTHROPIC_ENVIRONMENT_ID!,
  environmentKey: process.env.ANTHROPIC_ENVIRONMENT_KEY!,
})) {
  // finish serving this item before the body returns
}
```

Because the item is stopped when the body returns, await your session work inside it. To execute tools, pair the poller with `client.beta.sessions.events.toolRunner(...)`, or use the full worker, `client.beta.environments.work.worker({ ... })`.